Akil — New York City, a Claude marketplace plugin for NYC public records, names its listed tools with the prefix `akil_`. Among them are five concerned with buildings and property:

- `akil_building_permits`
- `akil_building_violations`
- `akil_building_violation_record`
- `akil_acris_transactions`
- `akil_brownfield_sites`

Properties and permits are among the subjects that the plugin lets users explore, with read-only access.